An architecture sketch for a bakery-ordering assistant shows double-headed arrows between Anthropic's review role and every `review-` folder in the customer's Amazon S3 bucket. The developer wants the arrows right before sharing the sketch.

For `review-responses/*`, the arrow points one way. In the Terraform setup file for Enterprise Frontier Safeguards (EFS) on Claude Platform, that prefix is read-only for the review role. Two statements cover it: `ReviewReadsCasesAndResponses` allows `s3:GetObject`, and `ReviewListsCasesAndResponses` allows `s3:ListBucket`. Both apply to any source identity (the purpose named when the role is assumed) except `anthropic-efs-review-removal`.

No statement in the review policy writes to `review-responses/*`, deletes from it or lists versions there, so the removal identity has no grant on that prefix at all. The policy can be read in the review-only copy, and the customer runs only the file from the **Connect storage** dialog box.